**`main.log` shows `was not applied` on a `sessionStatusLine` entry. Did Claude Desktop just skip one bad field?**

It dropped more than one field. In Claude Desktop on third-party (3P), a `sessionStatusLine` entry that reads `was not applied` or `Failed to parse managed config` means the app rejected the entire key, which is the key that turns on the status line above the message box. A `Failed to parse` entry also states what is wrong, so read it first. Compare your value with the basic shape, where `command` holds the program's full path with no arguments or shell syntax:

```json
{ "sessionStatusLine": { "command": "/opt/example/bin/status-line" } }
```

For a Windows path in JSON, double every backslash. Restart Claude Desktop once the key is corrected, because repeated failures aren't always logged.